**Timeouts, dropped streams and API errors in Ruby**

If a connection to the Claude API drops in the middle of a stream, the Anthropic Ruby SDK raises `APIConnectionError`, the class for all connection failures. Client timeouts, where the SDK stops waiting, also fall under it but have the narrower `APITimeoutError`. Errors sent by the API, as a response or as a stream event, are `APIStatusError`. One rescue clause for all these cases uses `APIError`. Compare `error_code` and `type` against symbols.

```ruby
begin
  # call the Claude API
rescue Anthropic::Errors::APIStatusError => e
  puts "overloaded" if e.type == :overloaded_error
rescue Anthropic::Errors::APIError => e
  # timeouts and connection failures
end
```